Yuki maintains a local test stack that starts with Docker Compose, and it fails when Claude Code runs it with Bash sandboxing on. Allowing more folders and hosts didn't help. She wants one rule covering the bare command as well as every variation with arguments, without listing each form separately.

A single entry in `~/.claude/settings.json` does it:

```json
{
  "sandbox": {
    "excludedCommands": ["docker compose *"]
  }
}
```

This setting runs `docker compose` commands outside the Bash sandbox. The ending ` *`, a space followed by an asterisk, makes the pattern match whether or not arguments follow the command.

Those commands then have no sandbox limits and are subject only to Yuki's permission rules and permission mode, so a prompt may not appear. Some matching forms can remain sandboxed, for instance one chained after another command with `&&`.